Supermetrics Ads & Marketing Analytics, a plugin in the Claude marketplace, goes beyond advertising reports. Its listing also includes social media scheduling and posting, and it names two tasks under that heading: scheduling social posts and replying to comments. The same listing notes that the plugin's analysis is read-only and that changes need the user's OK.